The Zoho Desk plugin for Claude, a customer support automation plugin in the Claude marketplace, includes five MCP tools for the basic handling of support tickets. `createTicket` creates a ticket and `updateTicket` changes one. Reading is split between `getTickets` and `getTicket`, and `deleteTicket` removes a ticket. Together they cover creating, reading, updating and deleting tickets in Zoho Desk.